**Q: I'm running a campaign through the canva-creator skill in Anthropic's small-business plugin. If I ask for a redo on one design option, it only remakes that one, right? I don't want to lose the others.**

Right. The canva-creator skill, which lives in the anthropics/knowledge-work-plugins GitHub repository, generates several Canva design options (called candidates) for each social row of your posting calendar. If you want a regenerate, it regenerates only that one candidate. The design stage closes at Checkpoint 2, which is satisfied once you have picked one design per calendar row. Copy drafting is the stage that follows that checkpoint.